EFS, short for Enterprise Frontier Safeguards, can be passed on by a company to the customers it serves with Claude. In this beta arrangement, the company's eligible customers use supported Claude models, and their safety data sits in a bucket that belongs to either the company or the customer. It is built for a specific request: a customer wants Claude's most capable models in your product, and its security team needs to know where safety data is stored and who reviews it. Offering EFS requires Anthropic's approval.